**Q: Which Kuliko AI tools handle subjects and documents?**

The Kuliko AI plugin for Claude, which connects a Kuliko study library to Claude, lists six tools in this area. Two concern subjects: `create_subject` and `list_subjects`. Four concern documents: `create_text_document`, `get_document`, `get_document_text` and `list_documents`. Note that `get_document` and `get_document_text` are separate tools. Kuliko's marketplace listing gives these tools by name only, without parameters or descriptions. The names match the library that Kuliko describes, which organizes every subject in one place and works from notes, PDFs, slides and documents.